Claude Code's JetBrains extension brings Claude Code into IntelliJ, PyCharm, WebStorm and other JetBrains IDEs. It runs the Claude Code CLI in the IDE's terminal and adds a diff viewer and selection sharing. Third-party providers work with it, as they do in the CLI and VS Code. The engine underneath is the same one that powers all Claude Code platforms.